Greta leads a platform team whose developers use Claude Code sessions on company machines all day. She has to lock down those machines' network access and wants a rehearsal before touching the whole fleet.

Before she switches Claude Code self-hosted runners to the egress rule, which limits what they can reach when they use the self-hosted Agent Proxy (public beta), she can test in a separate test environment with its own key and proxy. If the proxy was already running, she updates every copy of it. Then she updates the Claude Code that her runners start with.

Next comes a single test runner, unless existing runners need to register directly. Greta applies the rule by a tag, account, or pod selector of that runner's own before it starts, and gives it the proxy's address and hosts entry. She then checks that it passes the `/healthz` check.